**How to look up scopes for Zoom's TSP endpoints**

Zoom's Meeting API has a group of endpoints labeled TSP in the granular OAuth scopes reference that ships with the partner-built Zoom plugin in anthropics/knowledge-work-plugins, at `skills/oauth/references/granular-scopes.md`. Scope names in that file follow `product:action:resource`, with variants that add `:admin` or `:master`. Every TSP scope starts with the product `tsp`, so the lookup comes down to the resource and the action.

1. **Decide which resource the call touches.** The TSP group uses `tsp_account` and `list_tsp_accounts` for a user's TSP accounts, `tsp_settings` for the global dial-in URL, and plain `tsp` for the account's TSP information.

2. **For a user's TSP accounts, match the action.** The reference lists these scopes, each also with an `:admin` and a `:master` variant:

```
tsp:write:tsp_account        add
tsp:read:tsp_account         get
tsp:update:tsp_account       update
tsp:delete:tsp_account       delete
tsp:read:list_tsp_accounts   list
```

3. **For the dial-in URL, use the settings resource.** "Set global dial-in URL for a TSP user" is paired with `tsp:update:tsp_settings`, `tsp:update:tsp_settings:admin` or `tsp:update:tsp_settings:master`.

4. **For account-level information, include a suffix.** The two account-level endpoints have only suffixed scopes. "Get account's TSP information" takes `tsp:read:tsp:admin` or `tsp:read:tsp:master`, and "Update an account's TSP information" takes `tsp:update:tsp:admin` or `tsp:update:tsp:master`.

Three different TSP endpoints share the action `update`, and the resource tells them apart: `tsp_account` for a TSP account, `tsp_settings` for the dial-in URL and `tsp` for the account's information.